**Pre-launch checklist for code that redeems fallback credit tokens**

Work through these items before shipping a retry path for fallback credit. This Claude Platform beta (header `fallback-credit-2026-07-01`) can return a credit token with a refusal, and a retry on another model redeems it.

1. **The token survives its trip intact.** Follow the value through every queue, column and variable between the refusal and the retry. If anything edits or shortens it, the API answers with a 400 `invalid_request_error` that reads `fallback_credit_token: invalid or malformed`.

2. **The token's form agrees with the headers.** The object form requires the `fallback-credit-2026-07-01` beta on the request that carries it. Without that beta, the result is the 400 error `fallback_credit_token: Input should be a valid string`. Code that can't send the beta on the retry should pass a plain string.

3. **The retry leaves from the workspace that was refused.** This prevents `fallback_credit_token: does not belong to this workspace`.

4. **The retry reuses the refused request's credentials.** This is the fix for `fallback_credit_token: does not belong to this organization`, a message that ends with `this account` on Amazon Bedrock and Claude Models on Google Cloud (Google managed).

5. **Logs allow a side-by-side comparison.** Record the body and the `anthropic-beta` header of the refused request, and the same two items for the retry. The comparison can skip key order and whitespace, which have no effect.

6. **Both request IDs are stored.** Support needs the ID of the refusal and the ID of the retry, so save them as a pair.